**Does the MCP tunnel proxy on Claude Platform hot-reload its config? I added a route and requests for it aren't getting anywhere.**

Changes to `config.yaml`, including its `routes`, call for a restart of the proxy. On Docker Compose:

```bash
docker compose restart mcp-proxy
```

On Helm, run `helm upgrade`.

Skipping the restart is one of two causes of the proxy log line `no route for host`. The second is a `tunnel_domain` value that doesn't match the domain assigned to the tunnel. Copy the exact domain from the tunnel detail page into `tunnel_domain`, then restart the proxy. MCP tunnels are a research preview feature on Claude Platform.